A recipe-sharing site receives a flood of submissions every day and wants each one tagged by cuisine and meal type. The developer's main constraint is price per token, and some submissions are entire scanned cookbooks converted to text.

Claude Haiku 5.5 has the lowest starting price in the current lineup: from $0.10 per million input tokens and $0.50 per million output tokens. Those figures are "from" prices, so the full price list belongs in any budget. The model has a 1M-token context window for the long submissions and a max output of 128K tokens. Claude Haiku 5.5 uses adaptive thinking, which lets the model decide how much to think, steered by the effort parameter, and that parameter defaults to `medium` on the Claude API. Its knowledge cutoff is June 2026.